# Worked example: finding the bad credential in a Claude Code gateway test

Priya administers an LLM gateway for Claude Code and works in PowerShell. Her routing test with the gateway's administrative key has already passed, and she now checks a developer key she just issued:

```powershell
Invoke-RestMethod -Method Post -Uri "https://llm-gateway.example.com/v1/messages" `
  -Headers @{ "Authorization" = "Bearer <developer-key>"; "anthropic-version" = "2023-06-01" } `
  -ContentType "application/json" `
  -Body '{"model": "claude-sonnet-4-6", "max_tokens": 1, "messages": [{"role": "user", "content": "."}]}'
```

The first try returns `401`. Since the routing test worked, the developer key is either wrong or not yet in effect at the gateway. She corrects a copy error and gets a `200` with a `content` field, so the gateway accepts the key and forwards the request.

Next she tests Claude Code with the configuration she plans to distribute. She types the values in the terminal, not in a `.env` or settings file, so they disappear when the session closes:

```powershell
$env:ANTHROPIC_BASE_URL = "https://llm-gateway.example.com"
$env:ANTHROPIC_AUTH_TOKEN = "<developer-key>"
```

She runs Claude Code from a second window by mistake and sees `Not logged in`. The gateway log is empty, meaning no credential reached that session and no request went out. Setting the variables in that shell fixes it. Had the log shown a gateway `401` naming `x-api-key`, she would have moved the key to `ANTHROPIC_API_KEY`. A `401` from `api.anthropic.com` or the provider's endpoint would have pointed at the gateway's provider credential.

A later test reports `Failed to authenticate. API Error: 401`, which means a credential was sent and refused. The logged `401` names `api.anthropic.com`, so the developer key was accepted. The provider credential on the gateway is wrong or a placeholder, and she replaces it.